**Is Claude Opus 4.8 about to be shut off? I saw it called "legacy" and we still run production traffic on it.**

Legacy does not mean retired. Claude Opus 4.8 was released on May 28, 2026, its lifecycle status is "Active (legacy)", and you can still call it. The retirement commitment is "not sooner than May 28, 2027", which marks the earliest possible date and not a scheduled shutdown.

Anthropic does suggest that you consider moving to Claude Opus 5.6, which is the current Opus model. A migration guide covers what changes when you go from Claude Opus 4.8 to Claude Opus 5.6, so you can plan the switch while your existing traffic keeps running.